One developer maintains a birdwatching trip planner in her spare time and has a firm rule: no feature that needs its own execution code. She asks which Claude API tools respect it.

Server tools do. Anthropic's infrastructure runs them, so her application contains no handler code for them. The group has six members: web search, web fetch, code execution, advisor, tool search, and the MCP connector. Enabling web search in the Python SDK looks like this:

```python
client = anthropic.Anthropic()
response = client.messages.create(
    model="claude-opus-5-6",
    max_tokens=4096,
    tools=[{"type": "web_search_20260209", "name": "web_search"}],
    messages=[{"role": "user", "content": "Any recent crane migration news?"}],
)
print(response.content)
```

The cited results come back in the same response. One exception applies: results don't arrive this directly when Claude calls a server tool in the same group of parallel tool calls as a client tool, meaning one her application runs. Server tools can also add usage-based charges.